More than 80 pure virtual methods have to be overridden by any C++ delegate class written for the Zoom Video SDK on Windows. A program that cares about only a few events, such as session join or chat messages, cannot skip the others, though an empty body is an acceptable implementation:

```cpp
void onSelectedAudioDeviceChanged() override {}
```

The Zoom plugin's session join example, found in the anthropics/knowledge-work-plugins repository, gives this as one of its key points. The interface that declares these callback methods is `IZoomVideoSDKDelegate`.